Subscribers on Pro, Max, Ultra, Team, or Enterprise are the ones receiving a rollout of research tools in Claude, such as analysis code execution and scientific database search. Members of a Team or Enterprise organization need an Owner or Primary Owner to enable the tools first. The feature being rolled out is Claude Science, which is in beta and used at claude.ai/science.